**Q: My parser assumes the effective spend limits response is a bare JSON array of members. It's breaking. What shape actually comes back?**

A successful (HTTP 200) response from List Effective Spend Limits in the Claude API (`GET /v1/organizations/spend_limits/effective`) is a JSON object, not a bare array. It has two top-level fields:

- `data`: an array of spend summary rows, one per member and period, so one member can appear in several rows.
- `next_page`: an opaque cursor, either a string or `null`.

Iterate over `data` for the rows. To fetch more, pass the `next_page` value as the `page` query parameter of the next request. Pagination is by member, so a member's periods never split across pages. The endpoint supports Claude Enterprise organizations only.